**`amount` in `SpendSummary`**

`amount` is the effective spend limit in the Claude API's `SpendSummary` object, the per-member effective-limit report row. It is a non-negative integer written as a decimal string, in the minor unit of the row's `currency`. For USD that unit is cents, so `"50000"` means $500. A `null` value says that no limit applies for the row's `period`. Each period resolves independently, though, so a limit in another period may still cap the same member.